Asking questions of the Insider One CDP and its APIs in ordinary words is the job of a plugin available through the Claude marketplace. A user phrases a request in natural language, and the query goes to the CDP or the APIs. That plugin is called Insider One, and it can be added from its marketplace page, where the accompanying description speaks of it as Insider MCP.